**Q: Am I right that the browser `type` action in the Claude Messages API doesn't take an element to type into and just writes wherever focus is?**

That's correct. The browser toolset's `type` action, whose input is `BrowserTypeInput`, types a literal string at the current focus. The string goes in the `text` field, and the only other field is an optional `tab_id` for choosing the tab. No coordinate or element target is part of the input:

```json
{"text": "running shoes"}
```

This enters the characters `running shoes` wherever focus currently sits. Because the string is literal, key presses and shortcuts belong to a separate action, `key`, which presses a key or a chord such as "ctrl+a".